**Three levels in one PHP trace**

Suppose a PHP service opens an OpenTelemetry span named `summarize_issues` and, while that span is active, makes a request through the Anthropic PHP SDK. Reading from the innermost level outward, the trace holds the Claude API span, then the SDK span that contains it, then `summarize_issues`, which contains the SDK span. This nesting is what connects API spans to a service's own traces, and it comes from calling the SDK inside your span.